**Q: Form Creator plugin for Claude: can it get responses into a spreadsheet?**

It can. The marketplace listing for Form Creator, a plugin that works with Jotform forms, says it exports selected submissions to CSV or Excel. A submission here means one response that someone sent through the form. The word "selected" matters: the listing describes exporting the submissions you choose. The same listing says the plugin can review responses and compare answers, so you can look through what people sent before deciding which entries to export. All of this applies to forms available through the Jotform account you connect to the plugin.